A call to `GET /v1/user_profiles/{id}` returns one Claude Platform user profile, including the two fields that report Anthropic's open restrictions and bans. This trimmed example omits most other fields:

```json
{
  "type": "user_profile",
  "id": "uprof_011CZkZCu8hGbp5mYRQgUmz9",
  "enforcement_status": "unrestricted",
  "enforcement_actions": []
}
```

Profiles in create, update and list responses also carry `enforcement_status` and `enforcement_actions`. One caveat applies to Claude Platform on AWS, where these enforcement fields don't always report actions.